Whether an RBAC Group still belongs to the organization can be read from the response that returns its Claude Code managed settings. Three values are possible: `unknown` means this cannot currently be checked, `deleted` means the group is no longer among the organization's RBAC Groups, and `active` means it still is. The value is the `type` inside `rbac_group_status`, a `BetaClaudeCodeRBACGroupStatus` on the `BetaClaudeCodeRBACGroupManagedSettings` object, in the Claude Code Managed Settings API (beta, Claude Enterprise only):

```json
"rbac_group_status": {
  "type": "active"
}
```